**Before I rewrite my prompt to make Claude Fable 5.2 chattier during tool runs, is there anything simpler to rule out?**

Yes: confirm that your client actually receives what the model already writes. Between tool calls, Claude Fable 5.2 sends its updates as progress-update `thinking` blocks, which say what it found and what it will do next. Under the default `thinking.display` value, `"omitted"`, the text of those blocks is empty. A client that renders only `text` blocks can therefore look silent through a long agentic turn. Switch `display` to `"updates"` (beta, `thinking-display-updates-2026-08-18` header) or `"summarized"`, then show the non-empty `thinking` blocks between tool calls.